The identity token for Claude Tag's Federated agent access has a lifetime of 10 minutes and can't be revoked before it expires. Removing a connection stops Claude from using it: at once for a gateway, and within about a minute for a cloud role or authorization server (current behavior, may change). A token issued before the removal still stays valid until it expires.